The release's mock provider for single sign-on, used to try the console on a self-hosted Claude Managed Agents Docker Compose stack, issues an administrator's token to anyone who reaches it. On Docker Desktop, "anyone" covers the sandbox containers where agent tools run. Under some Docker Engine releases before 28.3.3, it also covers machines on your network. Run the mock provider with throwaway data only.